**Checking that the organization's line appears in Claude Desktop**

To confirm that your organization's text now shows above the message box in Claude Desktop on third-party (3P), look inside a session after restarting the app. An existing session only has to be opened, while a new one needs a message sent first. The restart means fully quitting Claude Desktop and opening it again. This check is the last setup step for the status line, done once the program is installed and `sessionStatusLine` is set.